Suppose an agent on Claude Fable 5.2 rewrites its `system` prompt midway through a session and then resends the full history. The thinking blocks following that change are now invalid, and the request carrying one of them gets a 400 error. Rebuilding `tools`, editing an earlier message, or compacting on the client between requests has the same effect. To have the API drop such a block instead of returning the error, set `prefix_mismatch_behavior` to `"drop_block"`.